Four months into a paid Claude subscription, a wedding photographer named Inès notices that she never entered her value-added tax (VAT) number. She would like to add it now, and she hopes the four invoices she already received can be corrected to match.

The first part is possible and the second is not. A Tax or VAT ID can be added or updated on a paid Claude account after signup. However, changes to billing details take effect only for future billing cycles. Previously completed invoices cannot be updated retroactively, so her four earlier invoices stay as they were issued.

To make the change for upcoming cycles, Inès logs in to Claude, goes to Settings > Billing, and clicks the "Update" button next to her payment method. She enters the ID in the Tax or VAT ID field of the payment update form and saves her changes.